Polling Anthropic's work queue, dispatching what arrives and executing tools is the cycle a worker performs in a self-hosted Claude Managed Agents environment. You do not have to write it by hand, because the SDK's primary path packages it as `EnvironmentWorker`. For a process that keeps serving until you cancel it, call `.run()`. A Python example, inside an async function where `client`, `environment_id` and `environment_key` are defined:

```python
worker = EnvironmentWorker(
    client,
    environment_id=environment_id,
    environment_key=environment_key,
    workdir="/workspace",
)
await worker.run()
```